An integration developer at a payer is writing a script that reads approved requests and passes their reference numbers and date ranges onward. He needs the exact formats, and he needs to know which values might be empty.

The Prior Authorization Review Skill in Anthropic's anthropics/healthcare repository stores these values in the `decision` object of `waypoints/decision.json`, written by its Decision & Notification subskill. The template reads:

```json
  "decision": {
    "outcome": "APPROVED/DENIED/PENDING",
    "auth_number": "PA-YYYYMMDD-XXXXX" or null,
    "valid_from": "YYYY-MM-DD" or null,
    "valid_through": "YYYY-MM-DD" or null,
    "limitations": [...] or null,
    "override_applied": true/false
  },
```

The `outcome` is APPROVED, DENIED or PENDING. The authorization number follows PA-YYYYMMDD-XXXXX, and both validity dates use YYYY-MM-DD. His script has to tolerate nulls, because `auth_number`, `valid_from`, `valid_through` and `limitations` can each be null. The true/false `override_applied` field shows whether an override was applied to the recommendation.